An artist manager has noticed that one client's song seems popular in short videos, and she wonders whether the interest also shows up in streaming, in song-recognition lookups and on air. She needs to know which platforms a single data tool would cover. The Claude marketplace listing for the Viberate music data plugin names seven: Spotify, YouTube, TikTok, Instagram, Deezer, Shazam and radio. According to that listing, the plugin offers streaming numbers, social metrics, playlist placements, audience geography and chart rankings across these channels for millions of artists and tracks. Because TikTok, Spotify, Shazam and radio all appear on the list, the platforms she cares about fall within the coverage that the listing claims.